**Got "Public cannot be private" while connecting Claude Code's Code Review to our GitHub Enterprise Server. What's wrong?**

That error points at your hostname. During Code Review setup on self-hosted GitHub Enterprise Server (GHES), "Public cannot be private" appears when the GHES hostname doesn't resolve to a publicly routable IP address. Code Review, the pull request reviewer for Claude Code on Team and Enterprise plans, reaches your server over the internet, so an internal or private network address won't work.

To fix it, update your DNS or network configuration so the hostname resolves to a public IP address. Once it does, retry the setup.